When a person planning an event decides which pieces of the job to keep and which to give to an AI, choosing so that human strengths and AI strengths both get used, they are distributing work thoughtfully rather than by default. Claude Academy's AI Fluency Framework Foundations course names this process Task Delegation. It is a component of Delegation, which the course presents as the first core competency of AI Fluency.